**`diffAddedDimmed` and `diffRemovedDimmed` in Claude Code themes**

`diffAddedDimmed` and `diffRemovedDimmed` apply to the dimmed diff that Claude Code displays after you reject an edit. The first sets the background of added lines in that view, and the second sets the background of removed lines. They are custom theme tokens, written in the `overrides` object of a JSON theme file in `~/.claude/themes/`:

```json
{
  "base": "dark",
  "overrides": {
    "diffAddedDimmed": "#1f2d24",
    "diffRemovedDimmed": "#33201f"
  }
}
```